# Troubleshooting: a short answer arrives with a very large input token count

**Applies to:** Python agents on the Claude API that use regular tool calling against tools with large results.

**Symptom.** The reply is modest in length, yet the request behind it consumed tens of thousands of input tokens. A recorded case appears in the Claude Cookbook's Programmatic Tool Calling guide of November 24, 2025. Its baseline agent ran `claude-sonnet-4-6` over a mock team expense API, and the final response showed 992 tokens out against 52,533 tokens in, for a total of 53,525.

**Cause.** Regular tool calling sends each tool result through the model. In the recorded case the `get_expenses` tool returned line items with receipt URLs, approval chains and merchant details, and those raw records went into the model's context window.

**A sign to look for.** Check whether the model is doing data processing in its prose. In that run, `claude-sonnet-4-6` selected every engineer's approved travel items, wrote out the addition and set the sum against the budget:

```text
**ENG007 - Grace Taylor (Software Engineer)**
- Approved travel expenses: $1,476.63 + $39.85 + $1,220.19 + $189.16 + $1,032.52 + $1,331.00 = **$5,289.35**
- Budget: $5,000 (Standard)
```

It repeated this for the Q3 expenses of all eight engineers, ENG001 to ENG008, and concluded that three had gone past the standard $5,000 quarterly travel limit. The tools were used successfully, and the problem was the token consumption.

**Remedy.** Programmatic Tool Calling (PTC) is built for this situation. Claude writes code that calls the tools inside the Code Execution environment, so filtering and summing of large results happen in code, and irrelevant data can be dropped before it reaches the context window. Add the `allowed_callers` field to each tool that should be callable through code execution. Tools without it default to model-only invocation.